The ID of a connector's directory listing, found at `directory_connector.id`, is also the address of any block on that connector in the Claude API's Connectors API. No separate block ID exists to look up or store, because a Connector Request Block (the object that keeps an organization's members from requesting one directory connector) is identified only through the connector it blocks. This beta API is limited to Claude Enterprise organizations without HIPAA readiness enabled, and Claude Platform (Claude Console) organizations cannot use it.